When a design is ready for engineering, it may need a spec sheet for the developers who will build it. Layout, design tokens, component props, interaction states, responsive breakpoints, edge cases and animation details are the things such a sheet covers. Anthropic provides a skill that generates this kind of developer handoff spec from a design. It belongs to the design plugin in the anthropics/knowledge-work-plugins repository on GitHub, and its name is `design-handoff`.